The Egnyte MCP server, listed in the Claude marketplace, goes beyond reading content and also has tools for uploading and organizing it. That group includes `upload_file`, `get_upload_url`, `create_folder`, `set_file_metadata`, `list_metadata_namespaces` and `list_projects`. They sit alongside the server's search, question, link and comment tools in a list of 24.